**Q: As long as I keep refreshing, a Claude Linked billing customer stays linked forever, correct?**

Not quite. Linked billing (Claude Platform OAuth beta) has two clocks. The customer's access token, which you use to call Claude, lasts at most 1 hour; before it expires, send the refresh token to the token endpoint to get a new pair. The refresh token lasts at most 1 year, counted from the code exchange that happened when you linked the customer. Refreshing hands you a new refresh token but does not push that date back. Track the refresh token's expiry for each customer, and link the customer again before it arrives.